**Q: To save money we pinned everything at `low` effort, including the Claude agent that refactors our codebase. Reasonable?**

Probably not for that agent. Effort controls how many tokens Claude spends on a response, and `low` suits simple or speed-sensitive tasks. Agentic coding and complex reasoning are the workloads that benefit from higher levels, which spend more tokens for more capability. How high to go depends on the model. On Claude Sonnet 5.5, agentic coding starts at `medium` for well-specified tasks and moves to `high` for harder or longer ones. On Claude Sonnet 5, `high` suits complex reasoning and coding, and `xhigh` is for the hardest coding and agentic tasks. Raise `output_config.effort` on the refactoring agent's Messages API requests, then evaluate the results on your own tasks.